The API response is the vehicle for a summary that Claude's servers produce during a long conversation. Once input tokens cross the configured trigger, the Messages API summarizes earlier content, returns the result in its response, and has it round-tripped through the response statelessly. This is how threshold compaction (beta, header `compact-2026-01-12`) handles its output, and it accompanies the feature's eligibility for zero data retention, restricted for Covered Models.